In the cluster that Hana maintains for a retailer, pods get out of the network only by way of a forward proxy. The server she deployed for Claude Code sign-ins can't contact the company's login provider and exits at boot with an OIDC discovery error.

For Claude apps gateway, the setting that fits is `oidc.use_proxy: true` in `gateway.yaml`, meant for a pod that reaches the identity provider (IdP) only through a forward proxy. The version matters: on gateways before v2.1.227, Hana would instead have to give the pod a direct route to each of the IdP's endpoints.

Two further conditions call for a different setup. If the pod also can't resolve the IdP's hostname, or the proxy refuses `CONNECT` to an IP address, she needs the gateway's proxy-only egress setup, which requires v2.1.277 or later.